Fine-tuning of Claude 3 Haiku in Amazon Bedrock, which lets customers create a customized version of the model from their own training data, became generally available after starting as a preview. Anthropic recorded the change in an update dated November 1, 2024, added to the article of July 10, 2024, that had first announced the preview.